A site reliability engineer named Tobiah maintains a nightly job that tidies configuration files using the Python Agent SDK. When the underlying Claude Code process falls over, his log shows only that something went wrong. He wants the exit status and any error output in the alert that pages him.

`ProcessError` gives him both. The Python Agent SDK raises it when the Claude Code process fails, and it is a subclass of `ClaudeSDKError`, the base class for every SDK error. The exception exposes two attributes: `exit_code`, typed `int | None`, and `stderr`, typed `str | None`. Either one can be `None`, so the alert code should allow for that:

```python
async def main():
    try:
        async for message in query(prompt="Tidy the config files"):
            print(message)
    except ProcessError as e:
        print("exit code:", e.exit_code)
        print("stderr:", e.stderr or "(none)")
```